**Finding which rule the auto mode classifier cited**

An administrator who sees that Claude Code's auto mode classifier blocked a tool call can learn which policy or built-in rule it cited. Set `OTEL_LOG_TOOL_DETAILS=1`, run v2.1.301 or later, and look at the `claude_code.tool_decision` OpenTelemetry event for a lowercase, underscore-separated value such as `"data_exfiltration"`, which stands for the Data Exfiltration rule. That value lives in `classifier_category`. Nothing appears there unless `classifier_verdict` equals `"block"`, and it's also missing when the classifier didn't give exactly one name or gave one Claude Code doesn't recognize.